# Troubleshooting: committed Claude Code settings only partly work after cloning

**Setup.** A team commits this `.claude/settings.json` at the top of its repository so that every clone shares it:

```json
{
  "permissions": {
    "allow": ["Bash(npm run *)"],
    "ask": ["Bash(git push *)"],
    "deny": ["Read(./.env)", "Read(./.env.*)", "Read(./secrets/**)"]
  },
  "extraKnownMarketplaces": {
    "acme-tools": {
      "source": { "source": "github", "repo": "acme-corp/claude-plugins" }
    }
  },
  "enabledPlugins": { "code-formatter@acme-tools": true }
}
```

**Claude Code still asks before npm scripts, though the deny rules work.** Allow rules in the committed file wait until you trust the repository folder itself. Trusting only a parent folder isn't enough. Deny and ask rules don't wait and apply in every session, trusted or not.

**The `acme-tools` plugin marketplace is missing.** The cause is the same. Entries under `extraKnownMarketplaces` take effect once you trust this folder.

**The marketplace is registered but `code-formatter` isn't available.** The `enabledPlugins` key turns the plugin on, but a plugin from an external source such as a GitHub repository still has to be installed once by each person.

**A push didn't trigger the ask rule.** Check how the command was written. `Bash(git push *)` matches the command text as written and doesn't match `git -C . push`.

**Contents of a denied file showed up.** The `Read` deny rules cover the file tools and the file commands that Claude Code recognizes, such as `cat`. Some Bash commands can still read a covered file, including `grep -r` run from the directory that contains it.